# Comparing the Four Outreach Sequences of outreach-composer

The outreach-composer skill in Anthropic's Small Business plugin defines four message sequences, one per scenario. They differ in length, spacing and the ceiling, or maximum word count, on each message.

| Scenario | Messages | Span | Send days | Ceilings in words |
|---|---|---|---|---|
| Cold outreach | 4 | 3 weeks | 0, +4, +11, +21 | 120, 60, 80, 40 |
| Warm or referral | 3 | 2 weeks | 0, +5, +14 | 150, 70, 50 |
| Post-meeting follow-up | 2 | 10 days | 0 (same day), +7 | 100, 50 |
| Re-engaging a quiet customer | 3 | 4 weeks | 0, +10, +28 | 90, 80, 70 |

**Openings.** A cold message explains why them and why now, with one small ask. A referral message leads with the connection by name and asks directly. The post-meeting message recaps what was agreed, what happens next and who does what, and the skill values sending it the same day over polishing it. A re-engagement message admits the gap honestly and carries no pitch.

**Middles.** Cold outreach follows with a comparable result from a similar customer, including a specific number, then something useful that asks nothing. The referral sequence adds the specific relevance to the prospect's situation. Re-engagement reports what has changed, such as a new service, new hours or a new capability.

**Endings.** The cold close-out says the sender will stop and leaves the door open, while the referral close-out mentions that the referrer will be told the sender tried. Post-meeting follow-up finishes with the specific next step if nothing has moved, and a promised proposal is handed to the `proposal-builder` skill. Re-engagement ends on a specific, time-bound reason to come back.